A duplicate filter that remembers session IDs would discard real Claude Managed Agents webhooks: after the first event for a session, later events for that session would look already seen. The mistake comes from reading the wrong `id`. The nested one, `data.id`, is deprecated and holds the resource's ID. The one that names the event is the top-level `id`, which has the form `whe_...` and matches the `webhook-id` header. In the Anthropic Python SDK, for an `event` returned by `client.beta.webhooks.unwrap()`:

```python
event_key = event.id                # whe_..., names the event
session_id = event.data.session_id  # names the session
```